The `model` field in a Claude Code settings file configures the model permanently. It sits at the top level of the JSON, beside keys such as `permissions`:

```json
{
    "permissions": {
        "allow": ["Bash(npm run lint)"]
    },
    "model": "opus"
}
```

This example selects the `opus` alias. In Claude Code's priority order, the field ranks below `/model`, the `--model` flag, and the `ANTHROPIC_MODEL` environment variable, and above `ANTHROPIC_DEFAULT_MODEL`.